**Q: Deploying through Microsoft Foundry. Should I assume that reasoning won't carry over between Claude models there, since we're not calling Anthropic directly?**

Don't assume that. In preserved thinking, where earlier `thinking` blocks are replayed in later requests, model switches work the same way on every platform. If one Claude model reads another model's blocks, it does so wherever both models are offered, Microsoft Foundry and Amazon Bedrock included. Any list that limits cross-model reading to named platforms is out of date.

Two conditions remain. The platform has to offer both of the models involved, and the preserved-thinking account rules still apply. Which models read which blocks is listed on Anthropic's Preserved thinking page.